The `callout` that follows the tier table in a tiered phase of the science teacher plan is required by Anthropic's `k12-lesson-differentiation` skill. There is one such block, in note style, and it holds the misconception watch and the conferring move. Each tier that needs one gets a sentence, with a limit of two sentences per level. The skill tells Claude never to bury this guidance inside the table cells or in a paragraph.